On Monday morning Hana, an organization administrator, finds that trace export from the Claude API is switched off. She starts asking in the team chat whether someone turned it off on purpose.

The telemetry destination, the Claude API's record of her OpenTelemetry collector, already says whether a caller or the API did it. A destination whose `state.type` is `disabled` carries a read-only `state.reason`, and its `type` is one of four values. `caller` means that an update set `state` to `disabled`. The other three, `sustained_failure`, `invalid_address` and `redirect`, mean that the API disabled the destination itself and name the cause.

```json
{
  "state": {
    "type": "disabled",
    "reason": {
      "type": "caller"
    }
  }
}
```

With this result Hana knows that an update request was responsible and that failing deliveries were not. Any of the other values would point her to the endpoint.